**Claude is mid-answer and I want to check which model and account I'm on. Do I have to wait?**

There's no need to wait. Run `/status` in Claude Code; it works while Claude is responding. The command opens the Settings interface on its Status tab, where you can read the version, model, account and connectivity.

The tab also has a `Session kind` row that tells you what sort of session you're in. In a background session it reads `background job · attached` when a terminal is attached and `background job · unattended` when none is. Every other session shows `interactive` in that row.